Chiara inherits an app registration at her publishing house's identity provider. Whoever made it wrote the callback address with the word `localhost`, and another team controls that system, so she cannot easily edit it.

Claude Desktop on 3P can match the registration. The `inferenceGatewayOidc` object, which describes the identity provider for gateway sign-in, has a `redirectHost` attribute with two possible values: `127.0.0.1` and `localhost`. The value `localhost` should be used only if the provider's registered redirect URI specifies it, which is Chiara's situation:

```json
{
  "clientId": "<client-id>",
  "issuer": "https://idp.example.com",
  "redirectHost": "localhost"
}
```

If her provider also requires an exact port match, she sets `redirectPort` to the registered port, so that the registered address has the form `http://localhost:<port>/callback`.